# How to extract a fetched document from a Claude Messages API (beta) response

This procedure takes a parsed JSON response from the beta Claude Messages API (`POST /v1/messages`) and pulls out whatever the web fetch tool retrieved. The example is plain Python over dictionaries.

1. Loop over the response's `content` array and keep blocks whose `type` is `web_fetch_tool_result`. Each has a `tool_use_id` and may have a `caller`.
2. Check the `type` of the block's own `content`. A `web_fetch_tool_result_error` block carries an `error_code` and no document. A `web_fetch_result` block holds the retrieved material.
3. From the `web_fetch_result`, read `url` and `retrieved_at`. The second is an ISO 8601 timestamp of when the content was retrieved, and it can be null.
4. Go one level deeper. The `content` of a `web_fetch_result` is a block of type `document`.
5. Branch on the document's `source`. A PDF has `type: "base64"` with `media_type: "application/pdf"`. Plain text has `type: "text"` with `media_type: "text/plain"`. Both kinds put the payload in a `data` string.

```python
import base64

def fetched_documents(message):
    for block in message["content"]:
        if block["type"] != "web_fetch_tool_result":
            continue
        result = block["content"]
        if result["type"] == "web_fetch_tool_result_error":
            print(block["tool_use_id"], result["error_code"])
            continue
        doc = result["content"]
        source = doc["source"]
        if source["type"] == "base64":
            body = base64.b64decode(source["data"])  # application/pdf
        else:
            body = source["data"]                    # text/plain
        yield doc["title"] or result["url"], result["retrieved_at"], body
```

The document's `title` is nullable, which is why the code falls back to the URL for a label. Its `citations` field is nullable too. When present, it is a configuration object whose `enabled` flag defaults to `false`.